**Q: Checking my sequence for Zoom RTMS: Client Ready goes out on the signaling socket, but only once the media handshake has finished. Correct?**

Correct. On the signaling WebSocket, which is the control-plane connection, the Zoom plugin's RTMS reference (anthropics/knowledge-work-plugins) shows this order. Your client sends a Handshake Request, msg_type 1. The signaling server answers with a Handshake Response, msg_type 2, which contains `media_server.server_urls`. You use that to reach the media server and complete the handshake on the media WebSocket. Only after that media handshake is complete does the client send Client Ready, msg_type 7, and it goes back over the signaling socket to the signaling server.